`model` and `messages` are required Claude API parameters, and each has a common mistake. A typo in the model ID returns a 404, so use a valid ID such as `claude-opus-5-6`. A `messages` array that opens with role `assistant` returns a 400, because the first message must have role `user`. This request body satisfies both rules:

```json
{
  "model": "claude-opus-5-6",
  "max_tokens": 1024,
  "messages": [{"role": "user", "content": "Hello"}]
}
```